**Checking model support before an upgrade on Amazon Bedrock (bedrock-runtime)**

Match recaps for a sports news site are written by Claude Opus 4.6 on Amazon Bedrock (bedrock-runtime). A step in the pipeline measures each play-by-play log first and trims the long ones. The engineer planning a move to a newer model asks whether that step survives.

The step relies on token counting, which estimates input tokens before a message is sent. On Amazon Bedrock (bedrock-runtime), token counting for the Messages API goes through Bedrock's `CountTokens` API and is available for four models only:

- Claude Opus 4.6
- Claude Opus 4.5
- Claude Sonnet 4.6
- Claude Haiku 4.5

A model outside that list, such as Claude Opus 4.7, has no token counting there. The separately listed Amazon Bedrock platform supports it with all models. After migrating from Claude Opus 4.6 to Claude Opus 4.7 or later, the engineer should recount the logs with the new model, because old counts shouldn't be reused.